Some MCP servers can't be removed by Claude Code, and their names show which ones they are. When Claude Code reports `claude.ai connector, Claude Code can't remove it`, the server belongs to this group. Any MCP server whose name begins with "claude.ai " (the text claude.ai followed by a space) is one of them, and they are called claude.ai connectors.